"Is anyone actually doing this?" a cautious co-founder asks before agreeing to spend a sprint on an agent. The example bank of the launch-your-agent skill anticipates that question about Claude Managed Agents and answers it with customer stories in two Claude blog posts: "the evolution of agentic surfaces" (claude.com/blog/building-with-claude-managed-agents) and "Claude Managed Agents: get to production 10x faster" (claude.com/blog/claude-managed-agents).

The bank says these production deployments share a common thread, which is also its pitch to founders. The agent operates inside systems the company already uses, such as the codebase, wiki, ticketing and chat, and the managed harness removes the infrastructure build entirely. That reading is the bank's own summary as of 2026-06-14, and the co-founder can check it against the stories themselves.